The `updateReevaluation` mutation changes an existing reevaluation in TRES Finance, where a reevaluation is a fair market value adjustment to inventory lots. As written in the tres-cost-basis skill for Claude Code, it requires `reevaluationId`, `unitPrice` (Decimal), `timestamp` (DateTime), `assetClassId` and `currency`. It returns a `status`.

```graphql
mutation UpdateReevaluation(
  $reevaluationId: Int!,
  $unitPrice: Decimal!,
  $timestamp: DateTime!,
  $assetClassId: Int!,
  $currency: Currency!
) {
  updateReevaluation(
    reevaluationId: $reevaluationId,
    unitPrice: $unitPrice,
    timestamp: $timestamp,
    assetClassId: $assetClassId,
    currency: $currency
  ) {
    status
  }
}
```